**What the `idp_hint=claude` parameter asks of an authorization server**

The `idp_hint=claude` parameter carries an instruction from Claude to a connector's authorization server: sign this person in with Claude and skip your own login form. Claude includes it after a click on **Continue with Claude** and omits it after **Use a different login**. In the example below, `CLAUDE_CLIENT_ID` is the client ID the server uses for Claude, not the OAuth app's client ID.

```text
https://auth.example.com/authorize?response_type=code&client_id=CLAUDE_CLIENT_ID&...&idp_hint=claude
```

Parameters can change while signing in with Claude is in beta.